Claude went silent across all of a manufacturer's Slack channels, and an attempt to connect a newly opened plant's workspace was turned away. Rashid, an Owner, traced the timing to the organization's recent switch to Zero Data Retention. He assumed the switch had also cleared Claude's earlier Slack work.

The silence is expected, but the assumption is wrong. If an organization adopts Zero Data Retention or another restricted compliance configuration after pairing a workspace with Claude Tag, the product that runs Claude in Slack, Claude stops responding in Slack and new pairings are refused. Nothing already stored is deleted, so session transcripts, memory, and routines remain on Anthropic's side.

To delete that data, Rashid disconnects each workspace in Claude admin settings. Messages and files in Slack itself stay under the workspace's own retention settings and have to be deleted in Slack.